Halfway through gathering order statuses for Priyanka's catering business, Claude reaches a supplier's login page and the task stalls until she types in her details. It happens on nearly every site she uses.

If she is on a Mac, 1Password for Claude addresses this; it is in beta on macOS. When a Claude in Chrome task requires signing in, Claude can request the login from 1Password, the password manager, instead of stopping at the login page. Priyanka approves each request with biometrics, so every sign-in still needs her confirmation. After approval, 1Password fills the credential directly, and Claude never sees her password or her one-time code. Claude in Chrome itself is the Google Chrome extension that lets Claude read, click, and navigate websites, and it's available on paid plans.